**Photos on the Android app?**

The Claude Android app has what Anthropic calls vision capabilities, meaning Claude can look at images. There are two ways to give it one: take a new picture, or upload a file. Either way, Anthropic says you get real-time image analysis. Anthropic listed vision capabilities among the features Android users get in its July 16, 2024 announcement, which said the Android app works just like Claude on iOS and the web.